You have a web app whose code runs entirely in the browser, and you want to offer signing in with Claude (beta). Picking **Public client** looks natural, since the Claude Console names browsers there. It's the wrong option here, because CORS isn't supported by the token endpoint. Stand up a server of your own to act as the back end, and then select the confidential client type.